**Q: We can't afford a final confirmation pass for our Claude API latency tests. Is the exercise still worth reporting?**

Yes, as long as the report claims less. A measured latency search normally ends by re-running its chosen results in a fresh pass over the eval, and those are the numbers it reports. If the budget can't reach that re-run, say so at the start, before the work begins.

What you can then deliver is directions with rough sizes. Mark which findings are solid and which are only hints, and for each one state what it would cost to settle. Readers can see which changes appear to shorten the wait and roughly by how much, without taking the figures as confirmed.